A nonprofit's volunteer coordinator wants her web developer to check, and then change, the overall access on a Zoom handbook without touching individual people. In the Zoom Docs API, that is the file's general access setting, which has its own path and two operations under the General Access tag:

```
GET   /docs/files/{fileId}/general_access_setting
PATCH /docs/files/{fileId}/general_access_setting
```

GET retrieves the setting, with the operation ID `GetFileGeneralAccess`. PATCH modifies it, with the operation ID `ModifyFileGeneralAccess`. The developer reads the current setting, then sends the PATCH to the same path under the base URL `https://api.zoom.us/v2`. Individual collaborators are managed separately at `/docs/files/{fileId}/collaborators`. The Zoom plugin's reference in Anthropic's knowledge-work-plugins repository lists these endpoints and says to check the Zoom API Hub for exact scopes before implementation.